**Q: In the Zoom plugin's fallback architecture example, `maxMs` is the longest a retry will ever wait, correct?**

Not quite. In the Zoom plugin's distributed meeting fallback reference (anthropics/knowledge-work-plugins), `maxMs` caps only the exponential part of the delay. Jitter, a small random extra wait, is added afterwards:

```ts
function backoff(attempt: number, baseMs: number, maxMs: number) {
  const exp = Math.min(maxMs, baseMs * 2 ** attempt);
  const jitter = Math.floor(Math.random() * Math.min(250, exp / 4));
  return exp + jitter;
}
```

The delay `exp` doubles with each attempt until it reaches `maxMs`. The jitter stays below whichever is smaller: 250 ms or a quarter of `exp`. With `baseMs` 300 and `maxMs` 5000, attempt 0 waits 300 ms plus under 75 ms, and a capped attempt waits 5000 ms plus under 250 ms.